`GET /v1/files?scope_id=$SESSION_ID` lists the output files of one Claude Managed Agents session, and `GET /v1/files/$FILE_ID/content` downloads one of them. In the curl calls below, `BASE` is `https://api.anthropic.com/v1` and `H` is a shell array holding the `x-api-key`, `anthropic-version`, `anthropic-beta` and `content-type` headers. The `ant` CLI offers the same two steps as `ant beta:files list` and `ant files download`.

```bash
curl -sS "$BASE/files?scope_id=$SESSION_ID" "${H[@]}" | jq -r '.data[] | "\(.id) \(.filename)"'
curl -sS "$BASE/files/$FILE_ID/content" "${H[@]}" -o output.md
```